**Q: Kill switch for the Claude Office add-in? Also, a way to block attachments?**

Both exist as slugs for the `disabled_features` manifest key, which lists features an admin locks for users. `addin.access` is the kill switch: when it is listed, the add-in refuses to run. `file.upload` stops users from attaching files to the conversation.

Think about scope before listing either one. An entry in `disabled_features` turns the feature off for everyone, whereas `addin.access` almost always wants scoping to a document `resource`, and `file.upload` is usually scoped the same way. That scoping is done through access policies, the add-in's `access_policies` key, for which the claude-for-msft-365-install plugin has a guided access-policies command.